Time to finish, which some people call TTLT, is the Claude API latency measure for how long it takes until a response is complete. For an agent, a single response's completion is not the wait that matters. The relevant figure there is the whole task, which includes every call the agent makes in its loop and everything that happens between those calls.